**Worked example: a research session with Aptus.AI - NextOS**

Consider a lawyer who has added the Aptus.AI - NextOS plugin from the Claude marketplace to an AI assistant. The plugin gives the assistant three tools for legal research on the Aptus.AI platform: `find_legal_sources`, `get_court_ruling` and `get_legal_source_provisions`. The lawyer asks in natural language and writes in English.

First, the lawyer describes a question without naming any act. The plugin can handle this kind of request by finding which legislation and case law bear on the question described.

Next, the lawyer names one regulation and asks what it says on the point at issue. The plugin finds what that regulation provides on the point. It does the same for a named law or supervisory document.

Third, the lawyer supplies the citation of a judgment of the Court of Justice of the EU, and the plugin finds what the ruling holds. An Italian ruling would also be within scope, since the plugin's case law covers Italy and the Court of Justice of the EU.

Each answer arrives as a report in English, one of three report languages alongside Italian and French. It contains the substance of each source, short word-for-word quotations, the act's in-force status and a link to the full text on Aptus.AI.

At the end, the lawyer asks what all this means for the original question. That conclusion is drawn by the assistant, because the connector's role is to retrieve and report.